clarity-ga4-comparison is a skill in the Microsoft Clarity Skills plugin that Automations.app publishes in the Claude marketplace. It compares separate, sanitized aggregates from GA4 and from Microsoft Clarity. In making the comparison, it avoids conflating four things: sessions, attribution, coverage and conversion metrics.